"Couldn't check the address against your authorization servers. Close this dialog and try again." appears in Claude Tag's **Connect a gateway** dialog, and "Couldn't check the addresses against your gateways and servers. Close this dialog and try again." is its counterpart in **Connect an authorization server**. Each **Federated agent access** dialog loads the organization's existing connections to look for address clashes before registering, and here that list didn't load. An unchecked address isn't registered. Close the dialog and reopen it. If the message persists, reload the page, then contact your Anthropic account team.